**Q: Which shell commands did Claude Code start auto-approving in 2.1.71 and 2.1.72?**

Both releases extended Claude Code's bash auto-approval allowlist. Claude Code 2.1.71 added eleven commands: `fmt`, `comm`, `cmp`, `numfmt`, `expr`, `test`, `printf`, `getconf`, `seq`, `tsort` and `pr`. Claude Code 2.1.72 followed with six more: `lsof`, `pgrep`, `tput`, `ss`, `fd` and `fdfind`. The changelog describes the 2.1.72 additions as reducing permission prompts for common read-only operations. Together, the two releases put seventeen more commands on the allowlist.